**Q: I've been working with the Schwab tools for a while, and my understanding is that `schwab-as-list-balances` is the one to use even for a single account. True?**

True. It is the only Schwab balance tool that returns an as-of time, which is given in Eastern Time. The Schwab read rules in Anthropic's Claude for Financial Advisors plugin tell Claude to read balances with it even for one account, and to carry that time with every balance and position figure.

Some figures may have no as-of time. In that case Claude is told to say so, and never to give today's date in its place.